A desktop tool for property managers downloads a PDF report from the Claude API and has to put it in the user's documents folder. The developer has the download call working in C# but does not know how to get the content onto disk.

In the Anthropic C# SDK, `client.Files.Download` returns a binary response, an unparsed `HttpResponse`. Call `ReadAsStream()` on it to get the content as a stream, then use `CopyToAsync` to write that content to a file:

```csharp
using System.IO;
using Anthropic;
using Anthropic.Models.Files;

AnthropicClient client = new();

FileDownloadParams parameters = new() { FileID = "file_011CNha8iCJcU1wXNR6q4V8w" };
var path = "/home/user/documents/report.pdf";

using var response = await client.Files.Download(parameters);
using var contentStream = await response.ReadAsStream();
using var fileStream = File.Open(path, FileMode.Create);
await contentStream.CopyToAsync(fileStream);
```

The destination does not have to be a file. `CopyToAsync` accepts any other `Stream`, so the same steps work if the tool later sends the report somewhere else.